A technology manager at a private capital firm is writing an internal guide for colleagues and needs the exact names of the agents they will see after adding the firm's new Claude plugin.

The Chronograph GP plugin, listed in the Claude marketplace for general partner (GP) teams, includes six agents:

- `chronograph-budget-vs-actuals-variance` compares company actuals to plan and flags off-plan companies.
- `chronograph-fund-quarterly-review-pack` builds a consolidated review pack for a single fund.
- `chronograph-gp-analyst` orchestrates portfolio and fund analysis end to end.
- `chronograph-markup-markdown-brief` identifies valuation changes and ranks them by impact on NAV (net asset value).
- `chronograph-portfolio-company-one-pager` generates HTML one-pagers and quarterly updates for limited partners.
- `chronograph-tvpi-attribution-by-company` decomposes a fund's total value into per-company contributions.

Her guide can pair each name with the task a colleague brings, and point broader requests to `chronograph-gp-analyst`.